**Row 10 and row 11 conditions side by side**

Rows 10 and 11 of the Security posture decision table (Compliance API daily check) are Look into verdicts handled by the placeholder rules.

| Row | Stored activity | Response entry |
| --- | --- | --- |
| 10 | None, or all older than `attested_at` | `attestation` present |
| 11 | None, or newest is not `control_failed` | `status` `failed`, `current_value` `null` |

Row 11 means your store lacks an attestation as Failed (`control_failed`). Act once when `status` leaves `failed`.